A finance director reviewing a request for AI coding tools wants reported results from a company that adopted them widely, at the level of a team, an individual and a whole department. Anthropic's case study on Deepgram, the speech-model startup, gives one figure for each. Deepgram's most productive engineering team runs roughly 95% Claude-written code. On team projects the company documented gains of 3–5x, while individuals reported more than 2x on routine work. Deepgram also replaced roughly 80% of its legacy research stack with a new agent-native environment. The numbers differ in kind: the team gains are described as documented, the individual gains are what people reported, and the 95% share belongs to one team and not to the whole company.